# Comparing the data-side skills in Dx Xaf

Dx Xaf, a Claude marketplace plugin, offers skills for DevExpress XAF (eXpressApp Framework) with EF Core and XPO in scope. Its subjects run from business model and business logic through controllers, views, editors, filtering, appearance and validation to security, reports and performance. Three of its skills deal with business objects. In the table, CRUD means creating, reading, updating and deleting objects.

| Skill | Purpose | When it applies | Named items |
|---|---|---|---|
| `devexpress-xaf-business-model` | Designs XAF business model classes with EF Core or XPO | Creating persistent classes, defining entity relationships, applying data annotations | One-to-many, many-to-many and aggregated relationships |
| `devexpress-xaf-business-logic` | Implements CRUD operations and business logic with `IObjectSpace` | Working with objects, committing changes, handling ObjectSpace events | `CommitChanges`, `Committing`, `Committed` |
| `devexpress-xaf-business-logic-xpo` | Covers XPO-specific CRUD and business logic patterns for XAF applications | Loaded when the XPO ORM is detected | `UnitOfWork`, `Session`, `XPCollection`, `XPQuery` |

The first row concerns the design of classes and how they relate to one another. The second concerns operations on objects, carried out through `IObjectSpace`.

The third row differs in rank. `devexpress-xaf-business-logic-xpo` is a sub-skill of `devexpress-xaf-business-logic`, and its loading condition is the detection of XPO as the ORM (object-relational mapper). Class design is arranged differently: the description of `devexpress-xaf-business-model` names EF Core and XPO together in one skill.